**Testing a freshly added Azure key before attaching it on Claude Platform**

Between adding a customer-managed encryption key (CMEK) and attaching it to a workspace, Claude Platform setup includes a check of the key. A passing check puts **Connected** on screen, while a failing one produces **Connection failed** and calls for troubleshooting. You trigger the check yourself in the Claude Console: open the **Encryption keys** list on the Data retention page, locate the Azure Key Vault key, and click **Verify**.